The chief financial officer of a small drug developer is preparing for licensing talks. She needs to know what comparable agreements and funding rounds have looked like in her company's disease area, so that she can judge an offer.

Comparing an offer with similar transactions is deal benchmarking, which the Maven Bio listing in the Claude marketplace names as a function of its connector. The listing says the connector provides three kinds of data for it: public-company financials, financing rounds and BD deals, meaning business development deals. The data is filterable by indication, the condition that a drug is meant to treat, so she can narrow it to her own area. The financials in the listing's description are those of public companies.